**I thought per-channel Claude Tag switches were Enterprise-only, yet our Team plan org has them. Why?**

They aren't exclusive to Enterprise. The Team plan normally uses one switch, **Respond in channels**, but a Team organization gets an enable switch and a **Claude Tag version** setting on each Slack workspace and channel page when any one of these holds:

* The **Slack** page, a workspace, or a channel is set to **Legacy (disabled)**, the earlier per-user Claude in Slack.
* A workspace or channel is set to **New** on its own page.
* A channel is switched off on its own page.
* A bundle or connector is added directly to a channel.

In those cases the **Slack** page shows **Respond in all channels** instead.